**Claude went silent after a bad rating**

Priya, who runs support for a software shop, disliked a draft that Claude posted in a Slack thread and clicked the thumbs-down button under it. Claude stopped answering there. Her colleague had added a 👎 emoji reaction to a reply the day before and nothing had happened, so she suspected a bug.

Both outcomes are normal in Claude Tag, which is Claude working in Slack. Some of Claude's replies carry a thumbs-up and a thumbs-down button for rating the reply. When someone selects the thumbs-down button, Claude mutes that thread and stops posting in it. It leaves a notice in the thread that begins:

```text
:mute: Claude is muted in this thread
```

An emoji reaction is a different thing from the button. A 👎 reaction on one of Claude's replies doesn't mute the thread.